First-`{`-to-last-`}` extraction is unsafe for JSON that Claude Sonnet 5.5 returns when the format was requested in the prompt. The model occasionally writes a draft ahead of the final JSON, and that span would capture both. Keep the last parsed value instead. Where the answer is a series of JSON values, for example one record on each line, keep the final run whose values are divided only by spaces, commas, or line breaks.